**Q: I'm new to this. What goes in the JSON body when I send SQL to Snowflake over HTTP, and do I have to name a warehouse each time?**

Only `statement` is required, according to the snowflake-api skill's reference in Anthropic's claude-tag-plugins repository. It holds one SQL statement, or several separated by `;` when you set `MULTI_STATEMENT_COUNT`. The body of `POST /api/v2/statements` can also carry `timeout`, `bindings` (a map keyed by strings starting from `"1"`, each entry a `{type, value}` object) and `parameters` (session parameters, every value a string).

`database`, `schema`, `warehouse` and `role` set the session context and fall back to your user's defaults. They are case-sensitive only for objects created with a quoted lowercase name.

```json
{
  "statement": "SELECT ...",
  "warehouse": "MY_WH",
  "bindings": { "1": {"type": "TEXT", "value": "abc"} },
  "parameters": { "TIMEZONE": "UTC" }
}
```